The `block` action creates a Claude Tag domain entry that refuses Claude's requests to the listed hosts, on every port, method, and path by default. This Python SDK example uses the Claude Tag API, a beta for Claude Enterprise organizations only:

```python
client = anthropic.Anthropic()

domain = client.beta.organization.claude_tag.bundles.domains.create(
    "capp_011CZkZjLP1cWxj5EtMmdgbq",
    match={"hosts": ["uploads.example.com"]},
    action={"type": "block"},
)
```

A block doesn't close every route to a host; opening a page with Claude's fetch tool is one that it misses. Check which requests domain entries don't cover before you rely on it.